**Practice problems: Microsoft Entra tokens and Claude API federation rules**

In Workload Identity Federation, Anthropic exchanges an Azure workload's Entra token for an access token when the token fits a registered issuer and a federation rule. `<APP_ID>` is the client ID of the app registration representing the Claude API audience.

**1.** A decoded token has `iss` of `https://login.microsoftonline.com/<TENANT_ID>/v2.0`. The registered `issuer_url` is `https://sts.windows.net/<TENANT_ID>/`. Does the exchange succeed?

*No. `issuer_url` must equal `iss` exactly, and these are the v2.0 and v1.0 URLs respectively.*

**2.** A v2.0 token meets a rule whose `audience` is `api://<APP_ID>`. What is wrong?

*A v2.0 `aud` is the registration's client ID, so the rule should hold `<APP_ID>`. The identifier URI passed as `resource`, such as `api://<APP_ID>`, is what a v1.0 token carries in `aud`.*

**3.** A team points its workload at an older registration that never set `requestedAccessTokenVersion`. Which version does Entra issue, and how can the team confirm it?

*Entra issues v1.0, and the decoded `ver` claim reads `1.0`. Tokens are v2.0 when the registration has `api.requestedAccessTokenVersion: 2`.*

**4.** That team's rule matches on `azp`. Will it ever pass?

*It will not. The caller's client ID is in `appid` on v1.0 tokens, and the two claims never share a token.*

**5.** One rule sets `subject_prefix` to a managed identity's whole 36-character object ID. Another uses the first eight characters. Compare them.

*The first is equivalent to an exact `claims.oid` match, and the Claude Console wizard sets both fields. The second must never be used: a partial-GUID or wildcard prefix authorizes every managed identity and service principal in the tenant.*